**New here. What's a "cloud environment" in Claude Code, and do I have to create one myself?**

A cloud environment is a saved configuration for Claude Code cloud sessions. It determines what network access Claude has during a session and what runs when the session starts. Whether you create the first one depends on your plan. After you connect GitHub on Pro, Max, or Ultra, an environment called **Default** is set up automatically. On Team and Enterprise, claude.ai/code creates **Default** for you in some organizations. In others, a **Create your first cloud environment** form appears: leave the prefilled name and network access unchanged, then click **Create & finish** to get the **Default** environment.